A game studio's dialogue generator sends requests to Claude without trouble under a developer's account. Yet the same developer can't get into the web interface where the workspace ID is found, and she assumes something is broken.

Nothing is broken. The studio uses Claude Models on Google Cloud (Anthropic managed), and that web interface is the Claude Console. In this offering, Google Cloud IAM decides who can open the Claude Console. Three predefined roles exist, and only `roles/claude.admin` on the project opens it. Her role, `roles/claude.user`, lets her send messages and manage workspace resources, but it doesn't include Console entry. `roles/claude.viewer` doesn't either.

She has two ways forward. A person who can change the project's IAM policy can grant her `roles/claude.admin`, or a colleague who already holds that role can open the Console and pass her the workspace ID.